**Does my timer measure my logger's work too?**

*New to the Anthropic Python SDK. I have a logger and a timer, registered as below. Which lines run when?*

```python
from anthropic import Anthropic

def logging_middleware(request, call_next):
    print("log: before")
    response = call_next(request)
    print("log: after")
    return response

def timing_middleware(request, call_next):
    print("time: before")
    response = call_next(request)
    print("time: after")
    return response

client = Anthropic(middleware=[logging_middleware, timing_middleware])
```

The logger sits outside the timer. Because it was registered first, the logging middleware wraps the timing middleware, and each attempt to send a request prints four lines in this order:

1. `log: before`
2. `time: before`
3. `time: after`
4. `log: after`

Both of the logger's steps fall outside the window between the timer's "before" and "after" code, so the timer doesn't cover them. The SDK's automatic retries pass through all middleware again, which means the four lines repeat for every attempt.